# Troubleshooting: Claude Tag isn't using Gong as expected

**Start by finding out whether the connector is live.** Pick a channel where the Gong connector is on, open a new thread, and send this message:

```text
@Claude what can you access from this channel?
```

Claude answers with a list, and Gong is in it once the connector is live. Both conditions of the test matter: the channel must be one where the connector is on, and the thread should be new.

**Gong works in new threads, but Claude doesn't use it in an older one.** Threads started after the connector was added pick it up without any prompting. A thread that already existed is different: there you ask Claude to use the service by name, for instance "@Claude use Gong to pull the summary of this call."

**You aren't sure the right host is allowed.** The connect form's **Allowed websites** field is preset to `api.gong.io`, but Gong assigns each company a separate API base URL, such as `us-46459.api.gong.io`. Look yours up in Gong under **Company Settings > Ecosystem > API**. It belongs under **Allowed websites** on the **Advanced** tab of the Claude Tag connect form.

**The connector was added without the plugin.** The Gong plugin from Anthropic's plugin marketplace is what tells Claude how to call Gong's API, and it is meant to be used together with the connector. Open the **Skills and plugins** tab in the Claude Tag settings (claude.ai/admin-settings/claude-tag?access=plugins) and add it there.